In the plan-payroll chain of Anthropic's Small Business plugin, the `payroll-prep` skill prepares the run and flags anomalies against individual people. A gate requires those flags to be handled one at a time, with payroll-prep walking through each anomaly separately. Claude is told not to collapse them into a single "looks good?" question. The reason the skill gives is that each flag is a person's pay.